**New here. My company routes Claude Code through a Claude apps gateway, and nobody gave me a spend limit. Can I still see how much I've spent?**

Type `/usage` in Claude Code. Version 2.1.319 (November 6, 2026) added three spend figures there for developers behind a Claude apps gateway who have no spend limit: today, this week and this month.

The gateway's version matters too. The figures appear only when the gateway itself runs 2.1.319 or later, so updating Claude Code on your own machine isn't enough. If `/usage` shows no spend and `claude --version` reports 2.1.319 or newer, ask whoever operates the gateway which version it runs.